**Review of a learner's setup notes for the MCP chatbot**

A learner taking Claude Academy's course "Building with the Claude API" wrote these notes while preparing the command-line chatbot that teaches the Model Context Protocol (MCP):

```text
- extracted cli_project_COMPLETE.zip
- installed dependencies with pip
- ran: python main.py
- saw a prompt, moved on
```

**Wrong archive.** The project to build on is the starter, `cli_project.zip`, which comes with a README of setup instructions. The other download, `cli_project_COMPLETE.zip`, is the finished version and is meant for checking work.

**A step is missing.** Setup has three steps: put the Anthropic API key in the `.env` file, install dependencies, and run the starter application to verify that everything works. The notes never mention the key.

**Tooling is acceptable.** Installing with pip is supported, and `python main.py` is the right command for standard Python, run from the project directory. UV is the recommended option, and with it the launch command becomes:

```bash
uv run main.py
```

**Verification stopped too early.** The chat prompt does signal a successful start, but the learner asked the running application nothing. Claude Academy's advice is to match the care taken in verifying to the cost of being wrong. Here the cost is high, since each later lesson rests on this setup, and the check amounts to only two questions: "what's 1+1?", whose answer must be confirmed as 2, and "what do the documents say?", which the model answers alone because the document tools are not yet built.